**How to add Claude Code to a pipeline in stages**

These steps follow the CI/CD play of the AI-native SDLC playbook, moving from low-risk jobs to ones that change things.

1. **Begin with read-only judgment steps.** Call `claude -p`, which runs Claude Code non-interactively, to triage a failed build, summarize a flaky test or draft the changelog. This step runs only after a failure:

```yaml
- name: Triage failed build
  if: failure()
  run: >
    claude -p "Read the build log at out/build.log. Identify the most
    likely cause, say whether the failure looks flaky or real, and write a
    three-line summary for the PR thread." >> triage.md
```

2. **Add write steps behind the gates you already have.** Suitable jobs include fixing lint, updating generated docs and addressing review comments through @claude mentions. With branch protection in place, whatever the agent writes shows up as a PR, and it has no route to push to main.

3. **Keep execution sandboxed.** Run agent jobs in containers under a network policy. Issue them short-lived scoped tokens, and give them no production credentials by default.

4. **Rehearse rollback before the agent needs it.** Reduce rollback to a single command that the agent can run, and exercise it regularly in staging so that it becomes the most practiced path in the pipeline. The playbook's closing the loop play (Stage 6: Maintain) calls this rollback when a control band is breached, so it has to be proven in advance.